A paralegal at a small real estate firm cannot recall the slash command for adjusting settings in the Legal Builder Hub, a plugin from Anthropic's claude-for-legal repository for discovering and installing community legal skills. He only knows that he wants another source of skills added to the list.

The exact command is not the only way in. The description of the plugin's `customize` skill says it should be used when a user says things such as "change my [thing]", "add a registry", "update my profile", "edit my config", or "customize". A registry is a GitHub repository or URL that the hub pulls community skills from, so typing "add a registry" matches what he wants. The skill is meant to trigger on that wording and walk him through the single change. The explicit form, `/legal-builder-hub:customize`, is available too.